**Claude loads `SKILL.md` only when the Skill is relevant, so I figured length is free. I pasted in a full API reference, about 900 lines. Any problem?**

Yes. For optimal performance, an Agent Skill's `SKILL.md` body should stay under 500 lines, and content should move into separate files as it nears that mark. Loading on demand doesn't make the length free: once Claude reads `SKILL.md`, each token competes with conversation history and other context. Move the API material into a file such as `reference.md`, leave the core instructions in `SKILL.md`, and add a line pointing to the new file. Claude then reads the reference only when it is needed.